Downloading the report seemed like a clever route for a developer at a coffee-subscription service. A note on an old security sign-off no longer shows on screen, so he hoped the exported copy, or an API call, would still contain it.

Neither does. Some organizations cannot save attestation comments on the Security posture page in claude.ai because of their data-handling settings. A comment saved before those settings applied remains stored with its attestation, but the page hides it. Nobody in the organization can read it on the page, in the report downloaded from the page, or through the Compliance API. When a save is refused with "This control's attestation has a comment that this page no longer shows for your organization," he should contact the Anthropic account team. Clearing the attestation would delete the hidden comment, and that deletion cannot be undone.